An open-source PHP wiki is gaining a "rewrite this paragraph" button, and administrators will choose their cloud from a dropdown: Google-managed Google Cloud, Microsoft Foundry, or Amazon Bedrock's `InvokeModel` API. The maintainer keeps mixing up which setup method goes with which choice.

In the Anthropic PHP SDK, these three clients come from static constructors, matched as follows:

| Platform | Class | Static constructor |
| --- | --- | --- |
| Claude Models on Google Cloud (Google managed) | `Anthropic\Vertex\Client` | `::fromEnvironment()` |
| Microsoft Foundry | `Anthropic\Foundry\Client` | `::withCredentials()` |
| Amazon Bedrock (`bedrock-runtime`) | `Anthropic\Bedrock\Client` | `::fromEnvironment()` or `::withCredentials()` |

Of the three, Bedrock's `bedrock-runtime` client is the one that offers a choice between both methods. The `bedrock-mantle` class, `Anthropic\Bedrock\MantleClient`, follows another pattern and is built with `new MantleClient(awsRegion: ...)`.